**Q: My SSH key has a passphrase. Claude Desktop asks for it on my laptop, but a coworker with the same kind of key never gets a prompt and can't sign in. What's different?**

Most likely the two devices use different SSH clients. When Claude Desktop connects an SSH remote session through the device's OpenSSH client, it asks for the identity file's passphrase after the host's key has been verified. The app's built-in SSH client never asks and passes over a passphrase-protected identity file. On the built-in client, your coworker can load the key into the SSH agent or switch to an unencrypted key. The Microsoft Store version of the app can't ask for a passphrase even with `sshTransport` set to `system-openssh`, so an agent-held key is the answer there too.